# Questions and answers for a first Claude Code mod with a pane

**Which files does a mod need?**

A Claude Code mod is a plugin built from three files. The manifest lives at `.claude-plugin/plugin.json` and carries fields such as `name`, `version`, `description` and `author`. `hooks/hooks.json` names the entry point with `{ "modules": ["./register.js"] }`. The JavaScript code goes in that file, `hooks/register.js`.

**How do I try it on my machine?**

Start Claude Code from the shell with the `--plugin-dir` flag set to the mod's directory, as in `claude --plugin-dir ./hello-tabs`. Once the Claude Code prompt is up, type the command the mod adds, such as `/hello-tabs`.

**Why is my pane above the prompt when I expected a sidebar?**

The sidebar beside the transcript appears in a wide fullscreen terminal. Otherwise the pane is a framed region above the prompt, which is what a narrower terminal shows.

**Where do `Box`, `Text` and `Button` come from?**

They come from `$.ui.resolve(e)`, called inside the `ui.render` hook, the hook Claude Code runs to learn what to draw. The call returns the elements the app can draw, and the hook returns a tree made from them:

```javascript
const { Box, Text, Button } = $.ui.resolve(e)
return Box({
  flexDirection: 'row',
  columnGap: 2,
  children: [
    Text({ children: ['Count: ' + count] }),
    Text({ children: ['Second column'] }),
  ],
})
```

**How do I lay elements out?**

Nest boxes. A `Box` can hold other boxes, text and buttons in its `children`. Its `flexDirection` prop takes `'row'` or `'column'`, and `columnGap` spaces the items of a row. `Text` receives its string through `children`, as the snippet shows with the module-level variable `count`.